**Our analysts have already built data prep pipelines in CARTO that encode our own business rules. Does Claude only get CARTO's stock tools, so that none of that work carries over?**

No, that work can be exposed to Claude. Teams using the CARTO MCP Server can publish CARTO Workflows as tools. Once a workflow is published this way, Claude can run it, so Claude is able to execute data preparation and analysis processes that the team defined around its own data and business logic. CARTO's Claude marketplace listing describes this as an addition to the server's other abilities, which include running spatial analyses, creating and editing maps, and building and running analytical workflows. Publishing is the step that makes a team's workflow available to Claude as a tool.